# Review notes: graders for a changelog plugin's eval case

These comments concern a case for `claude plugin eval` in Claude Code. The plugin's skill writes a long changelog file, and the case has this single grader:

```markdown
---
type: llm
---

The changelog should look good and the tests should have passed.
```

**Wrong type for a long file.** An `llm` grader gets its verdict from a judge model, so the result can change between runs, and more so as the text gets longer. Please grade the changelog with a `regex` grader over the file's contents, which checks the whole file identically each time.

**Vague rubric.** If you keep an `llm` grader, aim it at something short and rewrite the rubric as concrete PASS and FAIL conditions. "Look good" is neither.

**Nothing checks the steps.** A case should have one grader on the result, such as the final message or a produced file, and another on how Claude got there, such as `tool_used` or `tool_order`. The first tells us the answer was right, and the second tells us our plugin produced it.

**The test claim isn't verified.** To confirm that tests passed inside the run, change the prompt so it asks Claude to run them and write the outcome to a file. Grade that file, then add a `tool_used` grader whose `input_match` names the test command, so we know it actually ran.

**On your suggestion to script the check.** There are no custom-code graders. The choices are `regex`, `tool_used`, `tool_order`, `file_exists`, `llm`, and `baseline`. The first four are computed from the transcript and files at no cost, while the last two call the judge and add to the run's cost.